**Python: how do I add a spending cap to a Managed Agents deployment that already exists?**

Call `client.beta.deployments.update` with the deployment's ID and a `budget` object. Scheduled deployments, which start agent sessions on a cron schedule, belong to Claude Managed Agents (beta), so the method sits under `client.beta`:

```python
updated_deployment = client.beta.deployments.update(
    deployment.id,
    budget={
        "type": "limit",
        "max_list_cost": {"amount": "2000", "currency": "USD"},
    },
)
print(updated_deployment.budget.max_list_cost.amount)  # 2000
```

Watch the `amount`: it's a string in cents, so `"2000"` means $20. The returned object lets you confirm the value through `updated_deployment.budget.max_list_cost.amount`. The cap applies separately to each run started after the update.